**To save time on a prototype, I figured I could put my Zoom Video SDK key and secret straight into the iOS app and join sessions from there. That's fine, isn't it?**

Not according to the iOS Video SDK skill in the Zoom plugin for Claude, from Anthropic's knowledge-work-plugins repository. Its note on this reads "Keep SDK key/secret on backend only." and it states no exception for prototypes. In the path that the skill describes, your backend generates a short-lived Video SDK token, and the iOS app joins the session with the user's identity plus that token. The app holds the token, while the key and secret stay on the server. A backend service for token generation is also one of the skill's listed prerequisites.